"Beta Service" is the classification that Anthropic gives to signing in with Claude on Claude Platform. The term describes prerelease software, which Anthropic provides under the developer's agreement with it (for example, the Commercial Terms of Service) and under the Service Specific Terms. While the beta lasts, endpoints, parameters and behavior can all change, and the feature might not be suitable for production use.